**Terminal walkthrough: one link check without leaking the token into the shell**

A developer has the Anthropic CLI and an SDK-based service running on a workstation, both authenticated through Workload Identity Federation. She wants a quick look at whether customer `uprof_01HV9Z` is linked to her app in Claude Platform OAuth, which is a Beta Service and can change.

Her first thought is the SDK, but it doesn't send the `oauth_app_id` parameter that names the app in this lookup. The call has to go over plain HTTP, so she turns to cURL.

The request needs an access token for the app's operator service account, obtained from her workload. Exporting it as `ANTHROPIC_AUTH_TOKEN` for the whole session would have a side effect: the SDK and CLI would take that variable and use it in place of federation. She confines it to a subshell, where only cURL runs:

```bash
(
  ANTHROPIC_AUTH_TOKEN="<service account access token>"
  curl "https://api.anthropic.com/v1/user_profiles/uprof_01HV9Z?oauth_app_id=clid_01ABcDeFgHiJkLmNoPqRsTuV" \
    -H "authorization: Bearer $ANTHROPIC_AUTH_TOKEN" \
    -H "anthropic-version: 2026-10-21" \
    -H "anthropic-beta: user-profiles-search-2026-08-30"
)
```

The three headers carry the bearer token, the API version `2026-10-21` and the beta name `user-profiles-search-2026-08-30`. When the subshell exits, the variable goes with it.

Suppose `connection_status.type` comes back as `connected`. A connection to her app is active, and an Admin-role member would see **Linked** for this profile in the Claude Console. She doesn't conclude that the next request will bill the customer, because the status carries no such promise. Her service keeps its handling for the `403` codes and the two `402` billing errors on each customer-billed request.

She then sends a test request and finds no trace of it on the Console's User profiles page. That is expected: the figures refresh roughly once an hour, and a request can take a few hours to be counted.